# Audit Checklist: A Monorepo About to Be Mounted

Use this list before pointing a Claude Managed Agents session (beta `managed-agents-2026-04-01`, cloud sandbox only) at a monorepo with outside contributors via the `github_repository` resource. Skills are instruction packages that the platform discovers in the repository at session start.

**1. Sort the skill files by whether discovery finds them.**

| Path | Discovered? |
|---|---|
| `.claude/skills/changelog/SKILL.md` | Yes: one directory deep, at the root |
| `.claude/skills/SKILL.md` | No: it has no skill directory |
| `.claude/skills/tools/code-review/SKILL.md` | No: nested too deep |
| `skills/changelog/SKILL.md` | No: outside `.claude` |
| `packages/web/.claude/skills/lint/SKILL.md` | No: inside a package subdirectory |

The last row deserves a look anyway, because such skills can still surface once the agent reads files under that subtree.

**2. Read the whole skill directory.** The agent is shown each discovered skill's name, description and sandbox path. On a matching task it opens `SKILL.md` plus whatever scripts and resources come with it, so those files belong in the audit too.

**3. Check the format.** Repository skills use the same `SKILL.md` format as custom skills uploaded through the Skills API.

**4. List who can change these files.** Every committer can add or edit skill content, whether through a merged external pull request, a compromised dependency or ordinary contributor access. The platform loads the result without a review step.

**5. Consider the session's tools.** Injected instructions gain real capability from tools like `bash` and `web_fetch`.

**6. Decide.** Skill content counts as agent instructions and is part of your trust boundary. Mount the repository only if you trust it.